**`credentials: "omit"` on a Claude connector's file target**

`"omit"` is the `credentials` value for a target whose URL carries its own authorization, such as a short-lived signature. A target, in the experimental `io.modelcontextprotocol/files` MCP extension, is the object in a server's response that says where Claude sends or gets one file. If temporary credentials sign the URL, such as those of a cloud role, they have to last at least as long as the URL does. Anyone holding the URL can use it until it expires. For that reason, each URL works for a single file, and for either that file's upload or its download.